**Q: New to this. When Claude asks for a tool through Amazon Bedrock, does it run my function for me?**

No, your application runs it. Claude only describes what it wants, using a `toolUse` part: structured data in the assistant message that names the tool and lists its arguments. From there, your code takes these steps:

1. Pull the tool information (`toolUseId`, `name` and `input`) out of the `toolUse` part.
2. Call your actual tool function, such as `get_current_datetime`, with those arguments.
3. Send Claude a ToolResult message carrying the output, along with the complete conversation history.

That history has to contain the original user message and the assistant's tool use message. If a user asks "What time is it?", your server is the one that looks up the time and reports it back.